Total spend on a multi-turn Claude API job depends on how many turns the job takes as well as on the token rate. Take two Claude models given the same task: one completes it in a few turns, while the other needs many. The first may produce the smaller bill even when each of its tokens costs more. Comparing the two fairly means judging the quality of the output alongside the cost, and that comparison sometimes favors the model with the higher sticker price.